**Real-time notifications in MCP**

Real-time notifications are a Model Context Protocol (MCP) feature that lets a server inform its clients about changes without being polled for them. An MCP server is a program that provides context, and an MCP client is the component that maintains a connection to it. Notifications keep clients synchronized with the server and responsive to what changes there. Their delivery is best effort only, which means they do not fully replace polling.